**Q: Max number of images per Claude API request?**

The ceiling is 600 images in a single request, but it drops to 100 images for models with a 200k-token context window. Check which kind of model you are calling before you plan a batch.

The limit counts images across all messages in the request, not per message. If your request carries a conversation in which earlier user messages already hold images, those count toward the total along with the new ones. On a model with a 200k-token context window, for instance, a request with 60 images in one message and 50 in another comes to 110 and exceeds the limit of 100.